**`send_` on Ruby session events: both `type` keys stay**

`client.beta.sessions.events.send_` posts events to a Claude Managed Agents session. In Ruby SDK v2 (API version `2026-10-21`), events given as hashes look as they did before, with one `type` on the event and another on each content block:

```ruby
client.beta.sessions.events.send_(
  session.id,
  events: [{type: "user.message", content: [{type: "text", text: "Hello Claude!"}]}]
)
```

`client.beta.sessions.resources.add` differs: its `type:` keyword now has a default, so omitting it is fine.